**When your authorization server signs tokens with another algorithm**

If your authorization server signs JWT access tokens with an algorithm other than the one an example expects, the Model Context Protocol (MCP) authorization example (protocol version 2026-07-28) has to be edited to match. Python users who switch algorithms also need the authorization server's published keys to carry an `alg` value. The setting to look for is `RS256` in TypeScript and Python, and `RsaSha256` in C#. In TypeScript it appears in the options of the `jose` function `jwtVerify`:

```typescript
const { payload } = await jwtVerify(token, jwks, {
  algorithms: ["RS256"],
  issuer: ISSUER,
  audience: MCP_SERVER_URL.href,
  requiredClaims: ["exp"],
  clockTolerance: 30,
});
```